For a new saved portfolio, the `/pre-meeting` skill of Claude for Financial Advisors tells Claude to build the payload the way the analytics platform's own tool documents it. Positions are identified by 9-character CUSIP. Weights are fractions summing to 1.0 against a per-account value. Within a single account, the payload carries either weights or market values, never both. BlackRock Advisor Center is the skill's example of such a portfolio analytics platform.